Two questions help in vetting an account before you put an Amazon S3 bucket for Sealed Safety Data in it. First, does any automation there, such as a test account's cleanup job, delete buckets, keys, or roles? Deleting your bucket, its key, or its roles makes the bucket stop working, so check with the account's managing team. Second, is the account shared? Other buckets are allowed, but for customer-owned storage in the Enterprise Frontier Safeguards (EFS) beta, Anthropic recommends a dedicated account with just this bucket, never used for that purpose by another Anthropic organization.